**Nuxt is built on Vue, so I assume Nuxt 3 and a plain Vue SPA need the same workaround to keep the Zoom Video SDK in the browser. Correct?**

They differ. The Zoom Video SDK for web (`@zoom/videosdk`) must run client-side, but the framework-integrations guide in the partner-built Zoom plugin (Anthropic's knowledge-work-plugins repository) says a Vue single-page app needs no special handling for that. Nuxt 3 does, and the guide names two ways: a plugin file ending in `.client.ts`, or the `<ClientOnly>` component.

Its client-only Nuxt 3 plugin looks like this:

```typescript
// plugins/videosdk.client.ts
import ZoomVideo from '@zoom/videosdk';

export default defineNuxtPlugin(() => {
  return {
    provide: {
      zoomVideo: ZoomVideo,
    },
  };
});
```

A page then gets the SDK with `const { $zoomVideo } = useNuxtApp();`.